Claude Opus 5.6 is one of the Covered Models, the models that require data retention. On Claude in Microsoft Foundry, Covered Models require 30-day data retention unless you qualify to use them with zero data retention. Qualification is a question for your account team. Check this requirement before you deploy Claude Opus 5.6 in the Foundry portal.